**Give me the short list: what changes around thinking between Claude Haiku 4.5 and Claude Haiku 5.5 in the Messages API?**

There are two edits and one default to know about.

First, the request. `thinking: {"type": "enabled", "budget_tokens": N}` returns a 400 error on Claude Haiku 5.5, so change it to adaptive thinking:

```json
{
  "model": "claude-haiku-5-5",
  "max_tokens": 16000,
  "thinking": { "type": "adaptive" },
  "messages": [{ "role": "user", "content": "..." }]
}
```

Second, the response. Code that treats the first content block as the answer should select blocks by their `type` instead.

The default: a Claude Haiku 5.5 request with no `thinking` field runs with adaptive thinking. That means the response-parsing edit also applies to calls where you never configured thinking.